`mcp_tool_listing` blocks appear in assistant messages when Claude's MCP connector runs under beta `mcp-client-2026-09-15`, which pins a remote MCP server's tool list in multi-turn code. Send that beta in place of `mcp-client-2025-11-20` on every request, and pass each assistant message back unchanged with these blocks included. Code that reads `content[0]` must skip them. The beta is available on the Claude API and Claude Models on Google Cloud (Anthropic managed).

```python
client.beta.messages.create(
    model="claude-opus-5-6", max_tokens=1024,
    betas=["mcp-client-2026-09-15"],
    mcp_servers=[{"type": "url", "url": "https://example/sse", "name": "example-mcp"}],
    tools=[{"type": "mcp_toolset", "mcp_server_name": "example-mcp"}],
    messages=[...],
)
```